# Design note: per-group Claude Desktop settings on Windows

**Goal.** Two user groups need different Claude Desktop configurations for the organization's inference provider, delivered through the Windows registry.

**Rejected design.** The first idea was to put shared keys in machine policy (`HKLM\SOFTWARE\Policies\Claude`) and group-specific keys in user policy (`HKCU\SOFTWARE\Policies\Claude`). Claude Desktop doesn't merge these hives. With machine policy present, the app ignores the `HKCU` key as a whole, so the group-specific values would never apply.

**Chosen design.** Every group's full configuration goes through user policy, and `HKLM\SOFTWARE\Policies\Claude` stays empty. "Empty" is strict here. Machine policy counts as present when any `REG_SZ`, `REG_EXPAND_SZ`, or `REG_DWORD` value sits directly under that key, even one holding an empty string, or when the key's unnamed default value is set.

**Rules for the tooling.**

* Values are written directly under `HKCU\SOFTWARE\Policies\Claude`. The app never reads a value nested in a subkey, in either hive, and some ADMX-based and Policy CSP tools write them that way, so we inspect the registry on a test device.
* Values use registry types that the app reads. A key stored as `REG_QWORD`, `REG_MULTI_SZ`, or `REG_BINARY` produces a warning in the app's log and in the diagnostic report's `managed-config.txt`.
* `REG_EXPAND_SZ` is avoided. A single value of that type under `HKLM` would disable user policy while providing no configuration.

**Expected result.** Once the policy sets a key other than the app-behavior keys, the managed configuration is in effect. Users see a read-only in-app configuration window, and values they authored locally in `configLibrary` are ignored.